**How to Route a Scheduled Zoom Job to the REST API**

These steps apply the "APIs vs MCP Routing" guide from the partner-built Zoom plugin for Claude to a backend job. The guide chooses between `zoom-rest-api`, the skill for Zoom's REST API, and `zoom-mcp`, the skill for MCP (Model Context Protocol), through which AI agents call Zoom tools.

1. **State the request plainly.** The guide's sample is "Create meetings nightly and sync metrics to BI", where BI means business intelligence. It routes this request to `zoom-rest-api`.

2. **Check the primary requirement.** Scheduled jobs, reporting, configuration, deterministic automation, and strict retries and error handling all belong to `zoom-rest-api` in the decision matrix. The REST API is chosen because it puts requests, retries and idempotency under direct control.

3. **Confirm that no agent work is included.** A request such as "Let my assistant search meeting content and fetch transcripts" goes to `zoom-mcp` instead. "Automate meeting lifecycle, then let agents answer questions from summaries" needs `zoom-rest-api` and `zoom-mcp` together.

4. **Set up authentication.** The API-only deterministic backend, which the guide calls Pattern A, begins with `zoom-oauth` for app auth and the token lifecycle.

5. **Build the calls.** The second link in Pattern A is `zoom-rest-api`, which covers the create, read, update and reporting endpoints.

6. **Add events only when required.** Pattern A ends with `zoom-webhooks` for async event processing, a step that the guide marks as applying if needed.